An engineering manager keeps a wiki page listing commands that Claude Code should never run on team laptops. Some developers ignore it, add their own approvals, or launch with a flag that skips the prompts altogether.

Claude Code managed settings, the organization policy that outranks local configuration, can enforce what the wiki only requests. Permission rules for specific tools and commands go in `permissions.allow` and `permissions.deny`. These arrays merge entries from lower-precedence settings, so developers can extend a managed list but can't remove from it.

Two further keys provide permission lockdown. `allowManagedPermissionRulesOnly` limits which permission rules from developers' own settings apply. `permissions.disableBypassPermissionsMode` disables the `--dangerously-skip-permissions` flag.

A rule covers only the tool it names. Denying WebFetch blocks Claude's fetch tool, but `curl` and `wget` can still reach any URL if Bash is allowed.